**Three things to read for each low-scoring case**

*Hello! My Claude app has its first baseline and an LLM judge did the grading. How would I even notice if the grading itself were wrong?*

Pick a handful of the lowest-scoring baseline cases and, for each, read the model's actual output, the judge's reasoning and the expected value. Ask two questions: did the judge grade fairly, and is the ground truth (the expected answer) correct? `/claude-api hillclimb` requires this spot-check before round 1. If a wrong rubric or wrong expected value survives, every round of the loop goes after a harness fix for something that is really a measurement error. When you find one, correct it and re-run the judge on the stored transcripts.